**Retiring a Slack workspace and an unused Bundle from Claude Tag**

An administrator cleaning up after a reorganization might want to disconnect an old Slack workspace, remove a Bundle nobody uses, and adjust Claude Tag spend limits. None of those steps can go through the Claude Tag API (beta, Claude Enterprise organizations only), even with a key holding `write:claude_tag`. Connecting a replacement workspace, or connecting or disconnecting an Enterprise Grid, falls outside the API too. The place for all of it is claude.ai.